**Claude Haiku 3 to Claude Haiku 5.5: I've updated the model ID and tool versions. What else is specific to coming from such an old model?**

Three items remain for code leaving Claude Haiku 3 or Claude Haiku 3.5.

1. **Stop reasons.** Your response handling must cover two values: `refusal` and `model_context_window_exceeded`.
2. **Exact string matching.** If your code compares the string parameters of a tool call against exact values, allow for trailing newlines.
3. **Prompts.** Review them as part of the move.

These add to the changes required from every starting model, including Claude Haiku 4.5, such as recounting tokens and ending `messages` with a user turn.